**Q: I figured the Zoom Meeting SDK's active-speaker event hands me one user object, same as the join event, so I can share a handler between them. Does that hold?**

It does not, because the shapes differ. According to the Pattern 3 example in the Zoom plugin from anthropics/knowledge-work-plugins, the data for `onUserJoin` carries `userId` and `userName` directly, while the data for `onActiveSpeaker` is an array of `{ userId, userName }` objects. The field names match, but a speaker handler has to read them from the array's elements.

```javascript
ZoomMtg.inMeetingServiceListener('onUserJoin', (data) => {
  // data.userId, data.userName
});

ZoomMtg.inMeetingServiceListener('onActiveSpeaker', (data) => {
  // data: [{ userId, userName }]
});
```

The example suggests adding the participant to a list on the first event and highlighting the speaker on the second.